**Q: My understanding is that Lead Follow-Up for GoHighLevel drafts replies and does nothing more. Is that right?**

No, that leaves out part of the plugin. Drafting an SMS or email for each waiting lead is one job of MakeBox's Lead Follow-Up for GoHighLevel, and its Claude marketplace listing names three more follow-up jobs alongside it. The plugin finds leads that went quiet, meaning people who stopped answering. It sets reminders for follow-ups. It also shows who replied, so you can see which leads wrote back after your messages went out.